**Ubuntu 24.04 SSH hosts where the sandbox won't start**

An Ubuntu 24.04 host can have Claude Code's sandbox dependencies installed and still fail to run the sandbox in a Claude Desktop SSH remote session when it has no AppArmor profile for bubblewrap. It is one example of why installed dependencies don't guarantee a running sandbox. Claude Desktop reports such a host, where the sandbox is enabled but not running, with the `reason` `cannot_start`.